Amara uses one personal GitHub account for both weekend projects and her job. Her employer is on Claude's Enterprise plan, and before she clicks through the GitHub sign-in at claude.ai/code she wants to know whether anyone at work will see that account.

They may. When you connect GitHub in the browser for Claude Code cloud sessions, which run Claude Code on cloud infrastructure, Claude can also link the GitHub accounts you own to your Claude organization. This applies to accounts that have the Claude GitHub App installed. On Team and Enterprise plans, Owners of the Claude organization can see the linked accounts, including a personal GitHub account. If Amara's personal account has the Claude GitHub App installed and gets linked, the Owners at her company can see it among the linked accounts.